An engineer at a bike-rental service scripts the provisioning of her hosts. For a new test machine she wants a fresh tunnel made automatically, while the production machine must connect to a tunnel that a teammate already created by hand.

MCP tunnels for Claude Platform (research preview) handle both cases when programmatic access is used, meaning the host authenticates through Workload Identity Federation. The setup component, which is the `setup` service in the Docker Compose file, decides based on `TUNNEL_ID`. With the variable unset, it creates a tunnel. With an ID from the Claude Console, it attaches to that existing tunnel:

```bash
# Production: attach to an existing tunnel
export TUNNEL_ID=tnl_...
docker compose run --rm setup
```

Manual provisioning has no such choice. Without programmatic access, the starting point is always a tunnel created in the Claude Console.